# Live Transcription and Manual Captions Compared: Zoom Meeting SDK for Windows

The Zoom Meeting SDK offers two caption features through the `IClosedCaptionController` interface. The Windows example in the Zoom plugin (anthropics/knowledge-work-plugins) shows both, and they differ in where the text comes from and in who turns them on.

| | Live transcription | Manual closed captions |
|---|---|---|
| Origin of the text | Automatic speech-to-text | A person types it |
| Turned on with | `StartLiveTranscription()` | `EnableCaptions(true)`, then `EnableMeetingManualCaption(true)` |
| Role of the host | Host permission may be needed if the start call fails | Setup is host only |
| Reversing call shown | `StopLiveTranscription()` ends the service | `AssignCCPrivilege(userId, false)` removes a typist's privilege |

**Live transcription** behaves as a service with a start and a stop. `StartLiveTranscription()` launches it, and the example's comment on a failed start is "May need host permission". `StopLiveTranscription()` ends it and returns `SDKERR_SUCCESS` when it works. Here `g_captionController` is the example's pointer to the controller:

```cpp
SDKError err = g_captionController->StopLiveTranscription();
if (err == SDKERR_SUCCESS) {
    std::cout << "Live transcription stopped" << std::endl;
}
```

**Manual captions** take two switches and an assignment, which the example marks as host only. `EnableCaptions(true)` turns on the captions feature, and `EnableMeetingManualCaption(true)` follows it to turn on manual caption mode. The host next decides who may type by calling `AssignCCPrivilege(userId, assign)`. A value of true for `assign` grants the privilege and false takes it away. A `userId` of 0 stands for the current user.